Before writing any code, a developer planning a slide-deck generator in Python wonders whether showing Claude's output token by token, tools included, forces a hand-written request loop.

It does not. The Anthropic SDK's beta tool runner streams when `stream=True` is passed to `client.beta.messages.tool_runner(...)`. The manual loop around `client.messages.stream(...)` is meant only for applications that are not using the tool runner and still need per-token streaming with tools. In that case, set `eager_input_streaming` to `True` on each user-defined tool so that inputs stream as generated:

```python
tools = [{
    "name": "save_slide",
    "description": "Save the text of one slide",
    "eager_input_streaming": True,
    "input_schema": {
        "type": "object",
        "properties": {"text": {"type": "string"}},
        "required": ["text"],
    },
}]
```

With this flag the server no longer validates the input. The loop must validate it before running the tool, check `stop_reason == "max_tokens"`, and guard the stream against `ValueError`.